**Our research agent on Claude Opus 5.6 jumps into tool calls with no plan up front, and its write-ups are shorter than on Claude Opus 5.5. Did I break something?**

Probably not, since both are known differences. Compared with Claude Opus 5.5, Claude Opus 5.6 writes more concisely, can read more on research tasks, and can start calling tools before it states a plan. Review your prompts with those behaviors in mind, and use the guide Prompting Claude Opus 5.6 to steer them.

Older prompts need an extra pass. Instructions tuned for Claude Opus 5, Opus 4.8, 4.7, 4.6, 4.5, 4.1, or Claude Sonnet 5 should also be checked against the guide Prompting Claude Opus 5.5.